A logistics startup has just finished wiring up several hundred test cases for a Claude-powered email classifier that routes shipping complaints. The developer is about to launch the first full paid run, without ever having seen the pipeline score anything whose result she could predict.

Two control runs should come first, each sent through the whole pipeline. The first is an oracle, a known-good input: the reference answers themselves, or a variant that should score near 100%. The second is a null baseline, a known-bad input: empty output, a constant answer, or the majority class. For her classifier, that could mean always answering with the most common complaint category.

The oracle should pass and the null should fail. Both runs together take minutes, and they catch most wiring bugs before those bugs cost a full pass.